The initiating-coverage skill in Anthropic's anthropics/financial-services repository has a quality checklist with five "Model Functionality" items for the XLS financial model. All numbers must flow, so changing an assumption updates the entire model. The DCF (discounted cash flow valuation) links to the assumptions and projections. The workbook has no circular references or errors, all important cells and ranges are named, and the sensitivity tables work dynamically.